Keep your own copy of anything you upload to the Claude Files API, because the API will not return that content to you. An uploaded file can be referenced by `file_id` in Messages requests, but a request to download it fails with a 400 error. What you can retrieve are the outputs, such as charts, that the code execution tool or a skill produced. The marker that identifies these retrievable files is `"downloadable": true` in the file's metadata.